Claude's MCP connector, which connects to remote Model Context Protocol (MCP) servers, has beta status on every model. That status holds in the Messages API and in Managed Agents, on the platforms where each is listed. Its data handling status is "Not eligible" for zero data retention and also "Not eligible" for HIPAA. The applicable endpoint is `/v1/messages` when the request includes `mcp_servers`, and data from such requests is retained according to standard policy.